Calling Claude from a product with the credentials of the developer's own organization requires no OAuth app registration. The need changes if, for example, the developer wants customers to pay for usage through their own Claude organizations, a feature named Linked billing. That feature does require an OAuth app, which belongs to Claude Platform OAuth, a service in beta.